**Worked example: enrolling pricing-page visitors with Common Room's contact-actions skill**

A seller using the Common Room plugin asks Claude to put everyone who visited the pricing page this week into an Outreach sequence. The wording fits one of the contact-actions skill's trigger patterns, "put everyone who [signal] into [sequence]". The skill's instructions play out as follows, up to the point of picking a destination.

The first move is fetching the `Me` object, which holds the user's segments. Since the seller hasn't asked for a wider audience, it stays at the default of "My Segments".

Next, the phrase becomes a contact filter: web visits to /pricing in the last 7 days. After the audience is cleaned, Claude is to call commonroom_list_objects with the final filter, including `"recordCount"` in properties so that the total comes back. The preview gives the seller the count, the filter in plain language, the exclusions, and 5–10 sample rows showing each contact's qualifying signal. A total above 1,000 has to be narrowed, as the action would refuse it, and a total below 5 prompts an offer to widen.

The action is enroll_in_sequence, which handles sequences, cadences and flows in Outreach as well as Salesloft, HubSpot, Gong, Apollo, Groove, Nooks, Smartlead and Zoom Engage. It sends messages immediately and on the sequence's schedule.

Finding the sequence takes commonroom_list_action_destinations. `kind: provider` shows whether Outreach is connected, `kind: sender` lists who can send, and `kind: destination` lists the sequences. Outreach, like Gong, HubSpot and Zoom Engage, should receive the sender in that last call so that personal sequences show up.